`Your connected GitHub account can't see <owner>/<repo>`, a Claude Code refusal of a pull request ultrareview, has two fixes. If your local `gh` CLI can read the repository, run `/web-setup` to connect that login to your Claude account. Alternatively, install the Claude GitHub app at https://github.com/apps/claude/installations/new. Rerun `/code-review ultra <PR#>` or `claude ultrareview <PR#>` after the change. When `/web-setup` isn't available in your session, the message names only the app install.